**Rehearsal notes: could we get back from self-hosted Claude Managed Agents 0.20.0?**

Two engineers walked through a rollback plan for a Docker Compose deployment that runs release 0.14.0 and uses its own authorization service in place of the built-in roles.

The first engineer proposed deleting the old action names from the policy rules once the 0.20.0 names were added. The second objected that the old release still uses the old names, so both sets must remain while a rollback is possible. They agreed to take the new names from the table found by searching the new archive's documentation for `authorizer@v1`, and to review pattern rules, since allowing all `list` actions exposes people's memories to each other in 0.20.0.

Next came the authorizer setting. Only the new release's settings change from `auth.server/authorizer@v1` to `auth.server/authorizer@v2` (on Kubernetes, that's `server.config`). The old files keep `@v1`, the only value that the old release accepts, while 0.20.0 won't start with it. Their proxy checks the `X-Cma-Extension-Interface` header, so it will accept both versions.

The database needed different handling. To leave PgBouncer transaction mode, they had chosen to point the servers' connection string (`database.url` on Kubernetes) straight at the database. That edit goes into both releases' files, so a rollback connects directly too, and it's applied only to the running release.

Finally, they corrected the command names in the rollback script:

| Later name | Name to use in a rollback | Old release |
| --- | --- | --- |
| `cma-server` Compose service | `cma-onprem` | 0.15.0 or earlier |
| `cma-server-admin` command | `cma-onprem-admin` | 0.14.0 or earlier |